**CLAUDE.md becomes part of the system prompt, right? So Claude Code has to obey it?**

Neither part is correct. Claude Code sends the contents of CLAUDE.md, your written project or personal instructions, as a user message that comes after the system prompt. It is not inside the system prompt. Claude reads that message and tries to follow it, but strict compliance isn't guaranteed, and vague or conflicting instructions are the most likely to slip. Think of CLAUDE.md as context rather than enforced configuration. To block an action no matter what Claude decides, use a PreToolUse hook instead.